**A chunk that ranks well in both indexes rises to the top**

Suppose a search for "INC-2023-Q4-011" returns Sections 2, 7 and 6, in that order, from a vector index, and Sections 6, 2 and 7 from a BM25 index. Summing 1/(1 + rank) across both lists gives Section 2 a score of 0.833, Section 6 a score of 0.75 and Section 7 a score of 0.583. Section 2, first in one list and second in the other, leads the merged ranking. This is how the Building with the Claude API course on Claude Academy illustrates reciprocal rank fusion with its constant k set to 1.